Turning files that are not markdown into properly formatted MDX pages is one task that comes up when building a Mintlify documentation site. Two others are adding or changing content with correct component use and automating updates to the docs. All three are covered by one plugin for Claude, which appears in the plugin marketplace on claude.com under the name Mintlify.